"What did we tell [client] last time" is one of the questions a student in a law school clinic may need answered. The same student may also have a call or a client email to record, or may want to look back over a case's communication log. All three needs point to one skill in Anthropic's legal-clinic plugin (GitHub repository anthropics/claude-for-legal): `/client-comms-log`, whose companions in that plugin are `/client-letter` and `/status client`.